**Writing error handling for `speed: "fast"` calls to Claude. What comes back if we push too much traffic?**

You'll get a `429` or `529` error. Those are the codes a fast mode request returns when it exceeds fast mode's rate limits, ramp limits, or capacity, so handle both.

Fast mode, Claude's higher output-speed option, has a dedicated rate limit separate from the standard limits. Exceeding it produces a `429` with a `retry-after` header that says when capacity is available. Fast mode also has its own ramp limits: after a sharp increase in fast mode usage, a `429` can appear even while you're under your fast mode rate limit. On Claude Models on Google Cloud (Google managed), Google Cloud manages rate limits and quotas.